A security engineer at a newspaper, Amara, wrote a check that stops staff add-ons from launching processes in Claude Code. One morning a forbidden add-on loads anyway, right after she shipped an edit with a bug that raises an error in the check.

This is Claude Code's default behavior. A mod is a plugin that runs code inside Claude Code, and a policy mod is an organization's mod that allows, refuses or records other mods. It receives a `plugin.register` event each time another mod is about to load. If its `plugin.register` hook throws or exceeds its time limit, Claude Code skips the hook. The check fails open: the mod under inspection loads.

Amara can fail closed on a thrown error by attaching a `.catch` handler to the hook registration. She shouldn't rely on that handler for a check that exceeds its time limit.